**Which skills cover a four-platform video build**

A freelance developer named Tomás has been hired to add live video to a fitness brand's apps on Android, iOS, macOS, and Unity. He has installed the Zoom plugin for Claude, from Anthropic's knowledge-work-plugins repository, and wonders which parts of it apply when a job spans that many targets.

The plugin organizes its guidance as skills, and its "Native Video SDK Multi-Platform Delivery" use case lists six of them to chain together:

- `zoom-video-sdk`
- `zoom-video-sdk-android`
- `zoom-video-sdk-ios`
- `zoom-video-sdk-macos`
- `zoom-video-sdk-unity`
- `zoom-oauth`

Four of the names match Tomás's four platforms one to one. The remaining two, `zoom-video-sdk` and `zoom-oauth`, carry no platform in their names. The use case pairs this set of skills with a goal of keeping token auth, session behavior, and upgrade policies aligned across all four platforms.